A lab technician tags Claude in her research group's Slack channel, gets a prompt answer, and expects Claude to resume joining in on its own as it once did. Days pass, and it still speaks only when tagged.

In Claude Tag, answering a mention doesn't change a channel's **How Claude participates** setting. A mention brings Claude back when it stopped reading because of message volume or inactivity, but it won't undo a mention-only setting that someone selected.

She should open the channel's Configure page, using the **Configure** link in the footer of any Claude reply, and check the setting. If it shows **Only when @-mentioned**, it needs to be changed to **Respond automatically**. That change can be made on the Configure page, by asking Claude in Slack, or by an Owner or a Claude Tag admin in Claude Tag admin settings.